**Timeline: Claude Duet's safety design**

**2025.** Anthropic published its framework for safe and trustworthy agents. The framework puts people in control and treats privacy and secure interactions as basic requirements, and Anthropic later named it as part of the thinking behind Claude Duet, its proactive agent that acts on a user's behalf.

**October 23, 2026.** Anthropic published "Claude Duet safety, privacy, and security" in the month that Claude Duet launched in research preview. The post describes the agent as building on safety training in the Claude model and on safeguards found in products like Claude Code and Claude Managed Agents, with new protections added for working across accounts and acting for the user.

**December 10, 2026.** With Claude Duet out of research preview, Anthropic updated the post. The revision covers features added since October and reflects how approvals, sign-in and payments worked at that date. One of the added features lets a user take control of Claude Duet's browser. Claude doesn't see the page while the user works in it. Once control is handed back, however, Claude may be able to see what is on the page at that point, and that includes anything left in a form.

**Continuing work.** Anthropic says it spent a lot of time calibrating how often Claude Duet asks for approval. It calls approval fatigue a serious issue, because too many requests teach people to tap through them, sometimes without adequate consideration. The company says it will continue to adjust this calibration over time.